**Q: A contractor with an outside email address signed in by email link this morning, and the Compliance API Activity Feed has nothing. Her October 2026 sign-ins are still there. What happened?**

The feed's scope changed on November 13, 2026. It stopped recording activities that belong to a member's account for every member, and began recording them only when the member's email address is on a domain that your parent organization has verified. These activities include sign-ins by email link or social login, sign-outs, and account deletions.

If your parent organization hasn't verified her domain, this morning's sign-in wasn't recorded. Her October entries remain because activities recorded before the change stayed in the feed. SSO sign-ins continued to be recorded as before.